While cite-checking a draft, a law clerk finds a sentence saying that opposing counsel said X, Y and Z, followed by one transcript page. That page shows only Z. The brief-section-drafter skill in the litigation-legal plugin of Anthropic's claude-for-legal repository covers this case. It requires a pinpoint cite, meaning a citation to a specific spot in the record, to support the whole proposition, so the drafter must verify that the page backs X and Y and Z. When it backs only Z, there are two fixes. One is to split the cite:

```
said X (Tr. p. 10), Y (Tr. p. 12), and Z (Tr. p. 15)
```

The other is to narrow the proposition to what the pinpoint actually supports. The skill warns that partial support is how a tribunal catches a lawyer stretching.